`messages:` is the named argument of `$client->messages->create()` that carries the conversation turns to Claude in the Anthropic PHP SDK. Its value is an array of messages, and each message is an associative array with two keys, `'role'` and `'content'`. The quickstart passes it together with `model: Model::CLAUDE_OPUS_5_6` and `maxTokens: 1000`.

```php
$message = $client->messages->create(
    model: Model::CLAUDE_OPUS_5_6,
    maxTokens: 1000,
    messages: [
        ['role' => 'user', 'content' => 'What is a heat pump?'],
    ],
);
```